**Does the Anthropic Go SDK retry failed requests without any setup?**

*I was about to write my own retry loop around Claude API calls in Go, since I figured the client makes one try and gives up. Is anything built in?*

Retries are on by default. For certain errors, the Anthropic Go SDK tries again up to two times, so one call can produce three attempts: the first request and two retries. `option.WithMaxRetries()` changes that count.

The rules aren't identical for every method. Some create methods, such as `client.Beta.Agents.New()`, are retried in fewer cases to avoid duplicate resources. For those, the SDK retries only after a 429 Too Many Requests response, or when it couldn't connect and so never sent the request.